`timeout` and `max_retries` are the two Anthropic Python SDK settings that control how long a Claude API request may take and how many times it is retried automatically. When neither is given, `timeout` is 10 minutes and `max_retries` is 2. Supplying a value replaces the default for that setting, and a float for `timeout` counts seconds:

```python
import anthropic

default_client = anthropic.Anthropic()  # 10-minute timeout, 2 retries
custom_client = anthropic.Anthropic(timeout=20.0, max_retries=5)
```